**Which Claude API betas help when a harness can't avoid changing history or tools under preserved thinking?**

Two newer betas provide append-only forms, meaning ways to get the effect without altering what was already sent. That matters on models such as Claude Opus 5.5, where an edit invalidates the `thinking` blocks after it.

- `compact-2026-09-04` is on-demand compaction, for background compaction and keep-tail compaction.
- `inline-tools-2026-09-15` covers tools learned mid-session, changes to a tool that keeps the same name, and connectors that re-list their tools.

Check availability on your platform before designing around either one. For `compact-2026-09-04`, the Compaction and preserved thinking page names the supported models and platforms. Treat each beta's form as one more scheme to measure alongside your other options.